**One home per skill: plugin or MCP server**

A skill published for Claude Code should be placed in the plugin or on the Model Context Protocol (MCP) server, not in both places. A skill offered through both can be listed twice. Take a plugin called `my-plugin` and a server that users add under the name `docs`. If each contains a `pdf` skill, both the users and Claude can see `my-plugin:pdf` alongside `docs:pdf`.